**Has Smart Reports MCP for Claude shipped yet, or is it still just announced?**

It was released as a beta. Anthropic's Claude changelog announced on Dec 17, 2026 that Smart Reports MCP was available in beta for eligible Claude Enterprise organizations. The entry is titled "Smart Reports MCP is now available in beta" and lists the product as Claude and the account type as Enterprise. Smart Reports MCP is a feature that lets Claude Enterprise admins ask Claude in a chat how their organization uses Claude. Two conditions came with the announcement: the release carried the beta label, and it was offered to Enterprise organizations described as eligible.